**Which region's key and bucket a request falls under**

The Google endpoint that receives a request to Claude on Google Cloud's Agent Platform decides the request's region, and the beta Google-managed project data controls set keys and buckets region by region. Traffic sent to the global endpoint counts as `global`, no matter where Google serves it. The `asia-southeast1` regional endpoint maps to `sg`. The EU multi-region endpoint, plus regional endpoints of locations named `europe-` and onward, map to `eu`. The US multi-region endpoint, plus regional endpoints of locations beginning with `us-`, map to `us`. This list is not final, because Anthropic may introduce further regions.